A discrepancy report comparing TRES Finance wallet balances with DeBank's figures, delivered both as a PDF and as an interactive HTML file, is the output of one skill in the TRES Finance plugin for Claude Code. Wallets that are not EVM-compatible cannot be checked this way, because of what the skill describes as a DeBank limitation. The skill that does this work is called `tres-asset-balance-validation`.